An events company runs internal staff calls, public webinars and a custom video app built on Zoom's Video SDK. Its backend lead wants one piece of code to start transcription for all three instead of maintaining three copies.

The RTMS AI integration examples in the partner-built Zoom plugin for Claude do this with a single webhook handler and a list of start events. Each of the three product types has its own event name, and the handler ignores any event that is not on the list:

```javascript
const RTMS_EVENTS = ["meeting.rtms_started", "webinar.rtms_started", "session.rtms_started"];

rtms.onWebhookEvent(({ event, payload }) => {
  if (!RTMS_EVENTS.includes(event)) return;

  const client = new rtms.Client();
  client.join(payload);
});
```

`meeting.rtms_started` covers meetings, `webinar.rtms_started` covers webinars and `session.rtms_started` covers Video SDK sessions. Here `rtms` comes from `import rtms from "@zoom/rtms"`. Any other webhook event makes the handler return before a client is created.